A technical writer, Bogdan, asks Claude Code to fix a typo in `docs/current` during a worktree-isolated session. The edit is blocked once, then again, each time with the notice that the path "cannot be safely resolved". Other files save without trouble.

The block is issued by the worktree-isolation guard, which resolves symlinks to confirm that a write stays out of the shared checkout. When it repeats on one file, the likely cause is a committed symlink whose target contains `..`, as in this link:

```text
docs/current -> ../README.md
```

The fix is to go around the link. Bogdan checks where the link points and asks Claude to edit the target by its real path, for example: "Make the change in README.md directly instead of through docs/current."